A chief operating officer wants two things by Friday for the company's first hires in Poland: a verdict on whether to set up a local subsidiary, and a contract ready for the first employee to sign.

The international-expansion skill in the employment-legal plugin of Anthropic's claude-for-legal repository states that it delivers neither. It does not make the EOR (employer of record) vs. entity decision. It frames that decision for the right decision-makers, and its plan gives them a table, a permanent establishment risk flag if applicable, and questions for the CFO and tax.

It also does not draft the local employment agreement. It flags that outside counsel must do this. The skill's briefing request asks outside counsel what contract form is required or standard, what must be included, what is unenforceable, and what language or translation requirements apply.